**Worked example: routing requests with the internal-comms skill**

Agent Skills give Claude details on how a user wants documents created, data analyzed and workflows automated, and Anthropic says the result is consistent output every time. The example skill named internal-comms on Anthropic's Agent Skills page applies this to internal communications written in a company's preferred formats. Its scope is 3P updates (Progress, Plans, Problems), company newsletters, FAQ responses, status reports, leadership updates, project updates and incident reports.

The skill's instructions give Claude three steps: identify the communication type from the request, load the appropriate guideline file from the `examples/` directory, and follow that file's instructions for formatting, tone and content gathering. Here is where those steps lead for four requests.

1. **A team update on progress, plans and problems.** The type is a 3P update, so the skill directs Claude to `examples/3p-updates.md`.
2. **A newsletter for the whole company.** The matching file is `examples/company-newsletter.md`.
3. **Answers to frequently asked questions.** These go to `examples/faq-answers.md`.
4. **An incident report.** This type is within the skill's scope, but none of the three files above is described as covering it. The fourth file, `examples/general-comms.md`, is "For anything else that doesn't explicitly match one of the above".

After the file is loaded, the third step is the same in each case, and that file supplies the formatting, tone and content-gathering instructions. The skill also has a closing rule. When the communication type doesn't match any existing guideline, Claude is told to ask for clarification or more context about the desired format.